"CTEs for Readability" is a pattern in the `sql-queries` skill of the data plugin in Anthropic's knowledge-work-plugins repository. It chains three named CTEs (common table expressions), each with a comment stating its step: define the base population, calculate user-level metrics, then aggregate to summary level. A one-line `SELECT` reads and orders the summary.

```sql
WITH
-- Step 1: Define the base population
base_users AS (
    SELECT user_id, created_at, plan_type
    FROM users
    WHERE created_at >= DATE '2024-01-01'
      AND status = 'active'
),

-- Step 2: Calculate user-level metrics
user_metrics AS (
    SELECT
        u.user_id,
        u.plan_type,
        COUNT(DISTINCT e.session_id) as session_count,
        SUM(e.revenue) as total_revenue
    FROM base_users u
    LEFT JOIN events e ON u.user_id = e.user_id
    GROUP BY u.user_id, u.plan_type
),

-- Step 3: Aggregate to summary level
summary AS (
    SELECT
        plan_type,
        COUNT(*) as user_count,
        AVG(session_count) as avg_sessions,
        SUM(total_revenue) as total_revenue
    FROM user_metrics
    GROUP BY plan_type
)

SELECT * FROM summary ORDER BY total_revenue DESC;
```